A developer estimating the bill for a request in which Claude can call functions needs to count what goes in, what comes out, and any metered server work. What goes in is every input token, tool definitions in `tools` among them. What comes out is the generated output tokens. Metered server work means the usage-based charges attached to tools that Anthropic runs. Together these three items make up the price of a tool use request on the Claude API.